**Working on Google Merchant Center from Claude**

Someone who wants to fix, manage and report on Google Merchant Center without leaving Claude can find a plugin for that purpose in the Claude marketplace. Fixing includes finding disapproved products, managing includes updating products, promotions and shipping, and reporting includes product performance. The plugin that offers these three kinds of work is called Google Merchant Center by Markifact.